A user OAuth token or a Console session, together called an interactive credential, may be needed when a Claude API request gives a service account the `admin` role. Resending the current value is no exception: if the account is already an admin and the body repeats `"organization_role": "admin"`, the interactive credential may still be required. This constraint applies to the `organization_role` parameter of Update Service Account, `POST /v1/organizations/service_accounts/{service_account_id}`.